**Q: I saw a Code with Claude session about someone building a whole music company with Claude. How big was the team, and where was it based?**

The session listed on claude.com under the page address "I built an entire music tech company with Claude" describes a music tech company with zero employees. Its location is given as Estonia, and the session description opens with exactly those two details: "Zero employees from Estonia." The listing goes on to say that the company is shipping music products, among them a macOS gesture-to-MIDI app and Eurorack modules, and that Claude was used across both technical and go-to-market work.